**Prefilling the Claude Code composer from a link**

Text can be waiting in the composer when a link opens a Claude Code session in Claude Desktop (macOS, Windows, or Linux). Two parameter names deliver it on the `claude://code/new` deep link. The main name is `q`, and the link also accepts `prompt` as an alias, which means a tool that generates either spelling gets the same prefilled composer. Neither is required for the link to open Claude Code. Encode the text for URLs, and expect `q` text beyond about 14,000 characters to be cut off.

```
claude://code/new?prompt=Fix%20the%20failing%20test
```